"Loop engineering: Getting started with loops," the Claude Code article dated June 30, 2026, recommends using scripts for the deterministic work in a loop, where a loop is an agent repeating cycles of work until a stop condition is met. Its reason is cost: running a script is cheaper than reasoning through the steps. The example it gives is a PDF skill, which can ship a form-filling script that Claude runs each time instead of re-deriving the code.